# Version reference: Claude Science over SSH in the Claude desktop app

What Claude Science can do on a machine connected over SSH depends on your version of the Claude desktop app.

## 18.57950 or later: connecting

Go to **Science** in the sidebar, select **Add compute** under **Remote compute**, and select **Connect over SSH instead** if it's shown. Pick a machine or use **Add SSH connection**, then select **Connect** (or **Start new chat**, and send the message). After you select **Allow**, the machine is also available to your other chats in the app. Shell commands run as you, with no sandbox.

## 19.9903 or later: GPUs and file transfer

* Claude Science code can use a Linux machine's NVIDIA GPUs. On a cluster, or when code can't reach the GPU, ask for plain SSH commands for GPU work.
* Claude can export an analysis and copy files between machine and chat.
* Large files can be copied from the machine to a folder you've added from your computer.

## 19.28495 or later: sandbox prompt and shared packages

* Claude can run analysis code without Claude Science's sandbox if the sandbox can't start on the machine. Select **Allow** when the app asks. The question comes up only in chats written in the desktop app, never in the new version of projects, and not in most Team and Enterprise chats.
* New chats running sandboxed code on one machine share package environments, unless that machine uses Slurm or a network home folder.

## When code still won't run

Updating the app is the first fix if Claude can't run Claude Science code on the machine. The second is to also turn on **Let Claude Science run code on this computer**, which doesn't move the work: code still runs on the connected machine.